No column for Claude Opus 5.6 appears in Anthropic's table of legal summarization costs, even though that model is the recommended starting point. Its rates are $4.00 USD for a million input tokens and $20.00 USD for a million output tokens, and another model in the table has the same ones. That model is Claude Opus 5.5, whose column can be read as a guide, with the caveat that the two may produce different token counts.